**I keep seeing SEP-2085 mentioned in MCP discussions. What did it actually set up?**

It created formal procedures for two situations in the Model Context Protocol project. The first is succession: how a new Lead Maintainer is chosen when one leaves the role. The second is amendment: how changes to the governance structure itself are proposed and approved. SEP-2085, created on 2025-12-05, specified both as new sections, named Succession and Amendment, to be added to the MCP Governance document. The SEP has Final status and is a historical record of the accepted design, so later changes are not reflected in its text.